Pasting `/plugin install ...` into Zsh or Bash makes the shell look for a file called `/plugin`, and it finds none, because `/plugin` works only inside a Claude Code session. Zsh then prints `zsh: no such file or directory: /plugin`, while Bash prints `bash: /plugin: No such file or directory`. You can launch `claude` and retype the line at its prompt, or stay in the shell and use `claude plugin install <plugin>@<marketplace>`.